A few cases pushed through the whole pipeline, or a results file from a recent run, is enough evidence that an eval for a Claude API application works at present. Only with that evidence in hand does deeper review make sense. From there, the reviewer inspects the real code, configuration and data for each check, since the README is a description and not the thing being checked. Obtaining that proof of execution is the opening step of an eval audit.